When a project's impact is difficult to estimate in absolute terms, ranking it against related work still helps. One exercise fills in a three-row table: the scientist's own project plus two alternatives, which may be published or hypothetical. Every row names the framework type, gives Low/Medium/High scores with reasoning for the framework's X and Y axes, and closes with an overall assessment. The exercise is Phase 5 (Comparative Assessment) of Optimization Function Selection, in the scientific-problem-selection skill of Anthropic's bio-research plugin.